**Sort values that depend on the rest of the request**

Jules, a workplace tools administrator, wants employees ordered by when they last used Claude, first company-wide and then within one claude.ai project. His draft request covers a single day.

On the Claude API's List User Activity endpoint (Claude Enterprise plan, `read:analytics` scope), `order_by=last_activity_date` can be used only with `starting_date`, which opens a date range:

```
GET /v1/organizations/analytics/users?starting_date=2026-04-01&order_by=last_activity_date
```

Two more limits apply. The `chat_cowork_unified_metrics` sort values can be used only where Chat and Cowork unified is available. When Jules adds a `project_id` filter, which limits rows to chat activity in one project, `order_by` supports just three metrics: `chat_metrics.message_count`, `chat_cowork_unified_metrics.chat.message_count` and `last_activity_date`. His chosen field is among them, so it works for the project view too.